`CLAUDE_CODE_NONSTREAMING_TIMEOUT_RETRIES` is an environment variable that Claude Code 2.1.285 introduced on September 29, 2026. It applies to the non-streaming fallback request, a request that Claude Code sends without streaming as a fallback. When such a request times out, the variable puts a cap on how many times Claude Code sends it again.